**Q: I'm new to this. If Uber has Anthropic's Enterprise Frontier Safeguards in place, doesn't that mean Anthropic can look at Uber's data whenever it likes?**

Not according to Uber. Philip Martin, Uber's Chief Information Security Officer, said in an Anthropic interview published October 13, 2026: "the safeguards are in place, but our data is not accessible to Anthropic without our permission." Uber worked with Anthropic's team on Enterprise Frontier Safeguards, and Martin described them as a way to balance two needs. Anthropic wants to prevent the misuse of its frontier models. Uber needs to protect its customer data, its trade secrets and any other proprietary information. In Martin's account, the safeguards serve Anthropic's aim while access to Uber's data depends on Uber's permission.